**Error code `domain_read_only` and where to make the change**

The code `domain_read_only` comes with status `400` and a short message:

```text
the Bundle Domain is read-only
```

"Bundle Domain" is the message's name for a domain entry in a Bundle. The request attempted to update or delete a read-only entry through the Claude Tag API, a beta offered to Claude Enterprise organizations only. Edit or remove the entry in claude.ai instead. When claude.ai doesn't list it, ask your Anthropic account team.